**Migration checklist: from a single-file script to a C# console project that calls Claude**

A quick experiment with the Claude API may begin life as a .NET file-based app, a lone source file whose first lines tell `dotnet` how to run it. Moving that code into a normal project with the Anthropic C# SDK takes four checks.

1. **Create the project and add the SDK.**

   ```bash
   dotnet new console
   dotnet add package Anthropic
   ```

   These two commands give you the `.csproj` and the package reference. Your code goes in `Program.cs`, and `dotnet run` starts it.

2. **Delete the script header.** Remove both of these lines if they came along:

   ```
   #!/usr/bin/env dotnet
   #:package Anthropic@*
   ```

   Both are file-based-app syntax. Compiled through a `.csproj`, either one fails with `CS1024: Preprocessor directive expected`. The `#:package` line also has no job left, since step 1 already referenced the package.

3. **Move type declarations to the bottom.** `Program.cs` starts with `using` statements and continues with top-level statements, the code written outside any class. Each `record`, `class` or `struct` follows the last of those statements. A record sitting above `var client = new AnthropicClient()` stops the build with CS8803, the rule that top-level statements must precede type declarations.

4. **Look for implicit usings.** A project generated by `dotnet new console` has `ImplicitUsings` on, and Anthropic's C# samples count on that. If the destination is some other project, open its `.csproj` and search for `<ImplicitUsings>enable</ImplicitUsings>`. When the line is absent, write out whichever of these the code needs:

   ```csharp
   using System.Linq;
   using System.Collections.Generic;
   using System.Threading.Tasks;
   using System.IO;
   ```